New Brex engineers need to grasp subjects such as banking regulations and the details of the Mastercard integration, and Brex wanted them to do so without depending on tribal knowledge. The company's solution, reported by Anthropic on October 30, 2025 as a Claude Code best practice called Structured Context Management, was to write domain-specific context into every major directory of its monorepo, each in its own file named `CLAUDE.md`.